Task 5 (Report Assembly) of the initiating-coverage skill, in the equity-research plugin of Anthropic's financial-services GitHub repository, gives Claude length targets for the finished initiation report. Claude is instructed to write every section in full, and the workflow states the word count as "10,000-15,000 words minimum." For the layout, it asks for a minimum of 30-50 pages with page density of 60-80%. The report these numbers apply to is the DOCX file that Task 5 assembles from the work of Tasks 1-4.